`output_template.md` is a reference file of the business-pulse skill in Anthropic's Small Business plugin, kept in the anthropics/knowledge-work-plugins GitHub repository at `small-business/skills/business-pulse/reference/output_template.md`. It sets the exact structure that every Business Pulse report must follow. The template gives two structural rules. Sections must not be reordered, and a section may be omitted only if its connector, the linked tool that supplies its data, returned no data. An empty header is never to be left in the report.